Not every Slack message counts as Claude Tag activity. A message makes its sender active only when it is an @-mention, a direct message, an ask in a group direct message, or a thread post to which Claude replied; the rest are ignored. For a Slack user with a linked Claude account, a Claude Enterprise organization can read the total of those messages through the Claude API's List User Activity endpoint, `GET /v1/organizations/analytics/users`, using a `read:analytics` key. On deployments that offer Claude Tag reporting, the total is in `claude_tag_metrics.active_message_count`.